**Q: I've written plenty of runbooks by hand. How does the `/runbook` skill in Anthropic's Operations plugin structure the back half: troubleshooting, rollback, escalation, run log?**

Three of those four sections are three-column tables. Troubleshooting has the columns Symptom, Likely Cause and Fix, meaning what you see, why, and what to do. Escalation has Situation, Contact and Method: when to escalate, who to contact, and how to reach them. The run log is called History, with Date, Run By and Notes, where the notes hold any issues or observations. Rollback is the exception. It is not a table; it describes how to undo the procedure if something goes wrong. In the template they appear as Troubleshooting, Rollback, Escalation, History.